An amateur astronomer, Tobias, finds an MCP server that offers observing forecasts and wants to use it from his favorite chat client. The people who made the client have never heard of the server, and the server's operator has never heard of the client.

The Model Context Protocol proposal SEP-991, created 2025-07-07, calls this the "no pre-existing relationship" case and aims Client ID Metadata Documents at it. A user has discovered a server, the two sides are strangers, and both need to establish trust without prior coordination. The client identifies itself with an HTTPS URL that points to a JSON document of its metadata, which the authorization server can fetch and evaluate.

One exception applies: where client and server already have a relationship, SEP-991 says pre-registration remains the optimal solution. The proposal is a Final, historical record, and the current MCP specification holds the authoritative requirements.